Customers of a meal-kit service complain that the morning menu summaries are too long. The developer wants to shorten the instructions of the Claude Managed Agents agent that writes them, and wonders whether the scheduled job using it must be rewired by hand afterward.

It needs no rewiring when the resources are files managed by `ant apply` (Anthropic's `ant` CLI, 2.18.0 or later). Changing a resource takes two steps: edit its file, then run the command again. In `agents/menu-writer.md`, the Markdown body is the system prompt, so she edits that text and syncs:

```sh
ant apply --dry-run -v   # review the plan
ant apply
```

The agent gets a new version. Whatever references it, such as a deployment file containing `agent: ../agents/menu-writer.md`, is updated in the same run.